**Scoping worksheet: is this a content moderation job for Claude?**

**Part 1: Identify the task.** Write down what is being moderated. If it is user-generated content inside your application, such as posts or comments, Anthropic's content moderation guide applies, and the Claude Cookbook recipe at https://platform.claude.com/cookbook/misc-building-moderation-filter shows an example implementation using Claude. If it is interactions with Claude, stop here and use the guidance on mitigating jailbreaks and prompt injections.

**Part 2: Mark each statement that is true.** Each one is an indicator for using a large language model such as Claude over a traditional machine learning (ML) or rules-based approach.

1. Implementation should be cost-effective and rapid.
2. Decisions must reflect semantic understanding and still arrive quickly.
3. Policy decisions need to be consistent.
4. Moderation policies are likely to change over time.
5. The reasoning behind decisions must be interpretable.
6. Multiple languages need support without maintaining separate models.
7. Multimodal support is required.

**Part 3: A filled-in sample.** A recipe-sharing site receives comments in many languages, and users often attach photos. In Part 1 the team writes "user comments and photos", which makes this user-generated content. In Part 2 it marks statements 6 and 7. For statement 6, Claude can classify content in various languages with no need for separate models or extensive translation processes, streamlining moderation for a global customer base. For statement 7, Claude can analyze and interpret text and images alike, so a photo and its caption can be evaluated together.